Switching permission modes inside a JetBrains IDE uses the same two controls as Claude Code in a terminal. While a session is running, `Shift+Tab` moves to the next mode in the cycle. At launch, the `--permission-mode` flag picks the starting one, as in `claude --permission-mode default` for Manual, where Claude asks before most edits and shell commands. The controls match because the Claude Code JetBrains plugin runs Claude Code in the IDE's terminal.